**A 400 error with no error code when activating an EFS bucket**

A 400 response that lacks `error.details.error_code` is what the Admin API sends when Anthropic refuses the region, bucket name, or AWS account ID of your Amazon S3 bucket during activation. With no code to branch on, read the `message` field, which holds the instructions. This behavior belongs to the request that activates External Storage, Anthropic's record of the bucket you use for customer-owned storage in the Enterprise Frontier Safeguards (EFS) beta.